After three months on a returns assistant, a developer is moving to another project. Everything she learned about the rules, the pitfalls, and the checks lives in her head, and the colleague starting the next build is about to repeat her mistakes.

Cresta Conductor, an agent builder on the Claude Agent SDK, is described as a self-improving meta-agent, meaning an agent that helps build other agents. It helps builders turn what they learned from an agent build into a reusable memory artifact that captures patterns, business rules, and evaluation approaches. The builder can then share that artifact with the rest of the team as a skill, so others build from the same proven practices. Learning continues after launch too: production interactions, workflow outcomes, and feedback become new signals for the next improvement.